**I'm building a usage meter for my Claude Code status line. What's the shape of `rate_limits`, and why did my 5-hour number vanish mid-session?**

The object holds up to three windows. `five_hour` and `seven_day` each have `used_percentage` and `resets_at` (Unix epoch seconds). `spend_limit`, for users behind a Claude apps gateway, has those two plus `used_usd`, `limit_usd` and `period`, such as `"monthly"`. Its first two fields require Claude Code v2.1.251 or later; the other three can be absent and need v2.1.284 or later on both Claude Code and the gateway.

Any window can be missing independently of the others, and Claude Code removes a window when its `resets_at` time has passed, which likely explains the disappearance. `rate_limits` itself appears only for claude.ai Pro, Max and Ultra subscribers or behind a gateway that sets your spend limit, after the session's first API response.